The last comparison after a toy maker's token leak turns up two problems on the MCP tunnel linking Claude Enterprise to its inventory servers: a token that nobody recognizes, and the company's own certificate authority (CA) revoked.

The Owner follows the first case that applies. First comes an unknown certificate or token, meaning no cluster or host uses it and no Owner recognizes it. The Owner revokes it, unless the exception for an unrecorded CA that a running proxy might still serve rules out revoking certificates. Either way, the team responds to a compromised MCP tunnel, which is the toy maker's path.

With nothing unknown, the second case would apply: calls fail until the revoked CA is replaced. New connect tokens are deployed first if a connect token leaked, and then the engineer follows the procedure for a revoked CA.